**Keys revoked, connectors gone, tunnel archived. My checklist says four steps. What's missing?** *Research preview MCP tunnel in claude.ai, following the "This is a beta tunnel" leak steps.*

The fourth step is notifying Anthropic: contact your Anthropic account team. Whether you also need to make a request depends on what the tunnel's page displayed. If it showed no banner, ask for access to MCP tunnels as well, because you need that access to set up a new tunnel, and archiving the old one was permanent. A page without a banner is what an organization lacking access sees, with a **Tunnel token** in its place. Then check for wider exposure, since a private key, cluster, host, or Owner's account that could be exposed calls for further steps.